**Inviting a whole workshop**

Ingrid teaches a pottery course and wants all 60 former students to have personal access to a glaze calculator she made in Claude. Some live abroad, and some are slow to answer mail.

Email invitations for Claude artifacts (beta on Pro, Max, Ultra, Team, and Enterprise plans) will cover only part of that group. Each artifact allows up to 50 invited people from outside your organization, and pending invitations count toward the 50 along with accepted ones.

Timing matters too. A pending invitation expires after 30 days, so a student who waits longer than that can't use it. An accepted invitation doesn't expire. The invitation emails are in English, which Ingrid may want to mention to students who read other languages. For a group above the limit, "Anyone with the link" is another way to share the artifact.